**Can I skim the server's source code to come up with better eval questions?**

No. Anthropic's mcp-builder skill is explicit in its MCP Server Evaluation Guide: "At NO stage should you READ the code of the MCP server implementation itself." The rule appears in step 3 (Developing Understanding) and is repeated in step 4 (Read-Only Content Inspection), and its wording covers the whole process of creating an evaluation. What you work from instead is the target API's documentation, the tools' input/output schemas, docstrings and descriptions, and, in step 4, the content returned by read-only calls to the server's tools.